**Spreading a message with new content blocks stopped compiling**

Anthropic TypeScript SDK v1. This used to be fine for any message:

```typescript
const copy: Anthropic.MessageParam = { ...message, content: blocks };
```

**Answer:** `MessageParam` is now `UserMessageParam | AssistantMessageParam | SystemMessageParam`, and the system type allows a narrower set of content than the other two. Code that might receive any role needs to test `role` first, before it swaps or appends content blocks. This version leaves system messages untouched:

```typescript
const copy: Anthropic.MessageParam =
  message.role === "system" ? message : { ...message, content: blocks };
```

A `role` check is also needed before reading `clear_at` or `output_config`, which in `beta` appear only on the system message type.